"We're on Bedrock, so where do I turn on the preview feature?" asks the developer of a ski resort's lift-and-lesson concierge. The answer depends on which Amazon Bedrock API the concierge uses to call Claude.

With Claude in Amazon Bedrock on `bedrock-mantle` endpoints, beta names go in the `anthropic-beta` header, as on the Claude API, comma-separated in one header when there are several:

```
anthropic-beta: thinking-binding-controls-2026-08-01,compact-2026-09-04
```

Amazon Bedrock's InvokeModel API does not read betas from a header. It takes them from the `anthropic_beta` array in the request body, one name per element:

```json
{
  "anthropic_beta": [
    "thinking-binding-controls-2026-08-01",
    "compact-2026-09-04"
  ]
}
```

The comma-joined string from the header form should therefore be split into separate elements for InvokeModel. The names themselves stay the same, although not every platform accepts every beta, so each one needs checking for the platform in use.